**Worked example: trimming an audio clip in a web editor**

A user wants the end handle of a podcast clip moved left. The application offers the Claude API's browser use tool (`browser_toolset_20260801`) to `claude-opus-5-5`, and its executor, the code driving the browser, performs each call. One possible sequence follows.

*Seeing the handle.* A `screenshot` captures the viewport, but the timeline's labels are too small to read. A `zoom` call fixes that:

```json
{ "region": [400, 520, 900, 640] }
```

The four numbers are viewport pixels in the order `[x0, y0, x1, y1]`. The executor returns that area cropped and upscaled as an `image` block.

*Moving the handle.* Drag members accept coordinates only, so an element reference such as `ref_2` can't be an endpoint. `left_click_drag` presses at its `from` coordinate, drags to its `target` coordinate, and releases. For a drag with an intermediate stop, the custom route is `left_mouse_down` to press and hold, `mouse_move` to reposition the pointer, and `left_mouse_up` to release. Each of these takes a `CoordinateTarget`.

*Renaming the clip.* With the title field focused, the keyboard work goes to `key`, whose `text` has three forms:

```json
{ "text": "ctrl+a" }
```

The `+` joins keys into a chord. A space makes a sequence, so `"Backspace Backspace"` presses that key twice, and a lone name such as `"Enter"` presses one key.

*Holding a key.* If an editor control responds only while a key stays down, `hold_key` is the member to use. It holds a key or chord for `duration` seconds, from 0 to 30.

The API doesn't enforce input bounds, so the executor validates every coordinate against its viewport.